**What lasts and what vanishes among session disks**

Session storage in a Kubernetes install of self-hosted Claude Managed Agents can vanish at an unexpected moment or persist longer than planned. It vanishes when the install moves off an earlier release that preserved deleted sessions' volumes: the upgrade removes them for good, so needed files have to be copied out beforehand. It persists, disk and files together, past every deletion and even past uninstalling, when the storage class has its reclaim policy set to `Retain`.